To keep working installs running while you clean up after a Claude Enterprise MCP tunnel domain or ID correction, observe two limits. First, leave the certificate authority (CA) on the correct tunnel unrevoked. Second, on the other tunnel that became involved, preserve any token or CA that its own installs continue to use. What remains eligible for CA revocation is therefore narrow: a CA listed on the wrong tunnel that none of the installs there still needs.